Cache writes pile up while cross-worker reads stay at zero when four Claude API agents run side by side on the same report, each wording its prompt a little differently. Prompt caching keys on exact bytes, so four variations mean four entries that no other agent touches. If input tokens make up most of the bill, one agent could go over the report four times in sequence. The other remedy is to cut the number of parallel lanes and build them on a byte-identical prefix.